Settings > Wellbeing is the page where Claude's break reminders and quiet hours are created, edited, and removed. In the older Settings layout, the equivalent location is Settings > Time and focus. Users open it in Claude on the web or in Claude Desktop. The two controls, a daily-time nudge and light friction during reserved windows, are in beta on the Free, Pro, Max, and Ultra plans.